Marco, a technical writer, works in a Claude Code cloud session. He installed a plugin himself, and a plugin with the identical name also arrives from his claude.ai account. He needs to tell the two apart, be sure his own copy is not replaced, and switch off the other one.

As of Claude Code 2.1.239, cloud sessions show plugins synced from claude.ai as `name@synced`, so the suffix marks the copy that came from claude.ai. A synced plugin never overrides a same-named plugin that the user installed, so Marco's own copy stays in place.

Synced plugins also work with the enable and disable commands. Marco substitutes the plugin's name for `<name>`:

```bash
claude plugin disable <name>@synced
claude plugin enable <name>@synced
```

The first line turns off the synced copy, and the second turns it back on.